**Q: Our Claude Code self-hosted runners use Anthropic-managed git, so I assume `--push-outcome-on-release` pushes through that and the host needs no git credentials. Correct?**

No. The push made by `--push-outcome-on-release` uses the runner host's own git credentials, including on a runner that uses Anthropic-managed git. The flag makes a best-effort push of the session's outcome branches before the runner releases the session, so that the resumed session can start from those commits, and that push depends on the credentials the host has. Keep broadly scoped host GitHub credentials out of anything a session can read, since Claude can use any GitHub credential a session can read. Also restrict who can push to `claude/*` refs before setting the flag. Self-hosted environments are in public beta on Team and Enterprise plans.